**How to Set Up the Ruby LSP Plugin in Claude Code**

The Ruby LSP plugin connects the Ruby Language Server, a program that analyzes Ruby code, to Claude Code. These steps follow the instructions in its Claude marketplace listing.

**1. Install the plugin.** Ruby LSP is listed in the Claude marketplace.

**2. Check the Ruby version.** Ruby 3.0+ must be available in your environment.

**3. Install the server gem.** A gem is a Ruby package, and this one can be installed in either of two ways. The first is a command:

```
gem install ruby-lsp
```

The second is a line in your Gemfile, the file that lists a project's gems:

```ruby
gem 'ruby-lsp'
```

**4. Start asking.** Once the plugin is enabled, Claude Code gains Ruby code intelligence automatically. Requests are written in ordinary language, and the listing offers four samples:

- "go to the definition of this method"
- "what does this class do"
- "find all references to UserController"
- "rename the Invoice module across the project"

**Which files are covered.** Support extends beyond `.rb` files. The plugin also handles files ending in `.rake`, `.gemspec`, `.ru` and `.erb`.

**Extending it.** An add-on is an extension that adds to what the server does. The plugin's add-on system is extensible and supports Ruby LSP Rails, RSpec and other extensions from the community.